`--agent-proxy-url <url>` and `--no-agent-proxy-session-tokens` are Claude Code self-hosted orchestrator flags (public beta, Team and Enterprise plans) that configure the runners your `spawn-runner` hook starts. The first names a self-hosted Agent Proxy and reaches the hook as `SELF_HOSTED_RUNNER_AGENT_PROXY_URL`. It overrides that variable in the orchestrator's environment, and an unusable URL makes the orchestrator exit at start. The second, off by default, has runners register directly and reaches the hook as `SELF_HOSTED_RUNNER_NO_AGENT_PROXY_SESSION_TOKENS`. The hook must set these variables on each runner it starts.

```bash
claude self-hosted-runner orchestrator --hooks-dir ./hooks \
  --agent-proxy-url https://proxy.example.com
```